**Q: How do I change or clear a plugin's installation setting with the Go SDK? The string argument after `ctx` confuses me.**

That string is the target, meaning the `{target}` segment at the end of the path, and not the plugin ID. The Anthropic Go SDK offers two beta methods on `client.Beta.Organization.Plugins.InstallationSettings` for this.

`Update` takes `anthropic.BetaOrganizationPluginInstallationSettingUpdateParams`, sends POST /v1/organizations/plugins/{plugin_id}/installation_settings/{target}, and returns `*anthropic.BetaPluginInstallationSetting`. `Remove` takes `anthropic.BetaOrganizationPluginInstallationSettingRemoveParams`, sends DELETE to that same path, and returns `*anthropic.BetaDeletedPluginInstallationSetting`. The deleting method here is named `Remove`, not `Delete`.

```go
setting, err := client.Beta.Organization.Plugins.InstallationSettings.Update(ctx, target, updateParams)
removed, err := client.Beta.Organization.Plugins.InstallationSettings.Remove(ctx, target, removeParams)
```